**Naming the toolset family in a tool result (Claude Messages API)**

Some tools in the Claude Messages API are members of a toolset family, and a `tool_use` block for such a member can state which family it belongs to. The `tool_result` that answers it can state the family of that paired `tool_use` too. The family name may use only letters, digits, `_` and `-` (pattern `^[a-zA-Z0-9_-]+$`), with a minimum of 1 character and a maximum of 64. On both blocks the optional field that holds it is called `toolset_name`.